**When a button is unfamiliar or an answer falls flat**

An unrecognized control on a Claude screen can be captured in a screenshot and sent into the chat with a question about its purpose, which works because images are readable input. A weak result can be improved with the request "Ask me questions about what I'm trying to do, then write me a better prompt." Uncertainty about a feature can be settled with a direct question about how it operates. In all three situations, the helper to turn to is Claude itself.